The account-research skill of the Common Room plugin, in Anthropic's knowledge-work-plugins repository, sets two rules for what Claude's output may contain. The first reads "Every fact must come from a tool call." The second limits the briefing to sections for which Common Room returned data; all others are omitted. CRM & Ownership, for example, appears only if CRM fields came back, and Scores appears only if scores did.